**I've only used Claude Code by typing into it. How does a CI script give it an eval's prompt and grade what comes back?**

It runs Claude Code non-interactively with `claude -p`. In the example loop from Claude Academy's AI-native SDLC playbook, `$eval` is the path of a JSON eval file holding a prompt and checks:

```bash
( cd /tmp/run
  claude -p "$(jq -r '.prompt' $eval)" \
    --allowedTools "Read,Edit,Bash(make test)" \
    --output-format json > /tmp/result.json
  /tmp/evals/check.sh "$eval" /tmp/result.json ) || failed=$((failed + 1))
```

`jq` pulls out the prompt, the allowed tools are `Read`, `Edit`, and `Bash(make test)`, and the JSON output is saved to `/tmp/result.json`. The grading script `check.sh` receives the eval and that result, and each failure adds one to `failed`. `/tmp/run` is the eval's scratch checkout.